**Decision guide: checking a project against the Pydantic AI plugin**

A developer who is considering the Pydantic AI plugin can compare a project with the plugin's Claude marketplace listing on claude.com by asking three questions.

*Does the project involve writing Pydantic AI code?* The plugin is named for Pydantic AI and is aimed at it. The listing says that it helps to "write accurate Pydantic AI code from the start," so its stated goal concerns getting that code right from the beginning.

*Does the work fall within a topic that the listing names?* Five topics appear in the description:

- agents
- tools
- structured output
- streaming
- multi-agent apps

A multi-agent app that streams its results, for example, touches at least two of those topics. An agent that calls tools and returns structured output touches three.

*Is the help needed of a kind that the plugin claims to give?* For those five topics, the listing promises "up-to-date patterns, decision trees, and common gotchas." A developer who wants a current way to structure code is looking for a pattern. Someone choosing between approaches is looking for a decision tree, meaning a branching set of questions that ends in a choice. The common gotchas, or frequent pitfalls, concern anyone trying to avoid a mistake that is easy to make.

These descriptions come from the listing itself. The same page links to the plugin's source through "View source."